Omar, a backend engineer, is puzzled. The Claude Code CLI, the `claude` command in his terminal, answers normally, while the **Code** tab in Claude Desktop keeps returning 403 and authentication errors. He has signed out and in from the app menu, and he has closed and reopened the window three times.

Closing the window is the part that falls short. When the CLI works and Desktop doesn't, the step to take is a complete quit of the desktop app. On macOS that is Cmd+Q. After the app has fully exited, Omar launches Claude Desktop again and signs in once more. Should `Error 403: Forbidden` still appear, he can go on to check his internet connection and proxy settings.